Product feedback about Claude Code goes through the dialog that `/bug` uses for bug reports. The consent step is identical, and so are the rules for where a report is sent. The behavior during a response matches too: the dialog opens immediately while Claude is responding, whereas versions before v2.1.232 queued the command until the turn finished. The command for product feedback is `/feedback`, and it takes the report text as an optional argument.